**Q: I assumed thinking had its own separate allowance, so `max_tokens` in my batch requests only covers the visible answer. Correct?**

No. In the `params` of a request sent through the Claude API's Message Batches API, thinking tokens count toward `max_tokens`, the parameter that sets the maximum number of tokens to generate before stopping. Thinking and the answer draw on the same limit.

Suppose a request sets `max_tokens` to 4096 and the model spends 1,024 tokens thinking. Those 1,024 tokens come out of the 4,096, which leaves 3,072 for the rest of the response. When you configure the `thinking` parameter on a batched request, size `max_tokens` to cover both parts. The highest value allowed for `max_tokens` differs from model to model.